The browser use tool on Claude Platform is eligible for zero data retention (ZDR), though restrictions apply to Covered Models. It is a client-side tool, with the browser running in the developer's application. Anthropic does not run the browser actions, and it does not retain page content beyond standard API handling.